Diego builds features for a restaurant booking app. His routine in Claude Code is to select Opus while working out an approach, then switch by hand to Sonnet once it is time to write the code. Some days he forgets the second step.

Claude Code has a model alias, a short name accepted by the `model` setting, that does this swap for him. The `opusplan` alias is a special mode: it uses `opus` during plan mode, then switches to `sonnet` for execution. The pairing follows what each alias is meant for, since `opus` is the recommended starting point for complex, multi-step work and `sonnet` suits lighter, well-scoped tasks.

Diego sets `opusplan` as his model. On the Anthropic API that gives him Opus 5.6 for planning and Sonnet 5.6 for execution, which he should use with Claude Code v2.1.354 or later.